**Which TypeScript clients take a workspace ID? A side-by-side comparison**

The Anthropic TypeScript SDK reaches beyond the direct Claude API through additional npm packages, each with its own client. They cover Amazon Bedrock, Claude Platform on AWS, Microsoft Foundry, and the two variants of Claude Models on Google Cloud (Google managed and Anthropic managed). Two of these clients resemble each other closely: both are in beta, and both accept a workspace ID in either of two ways.

| | Claude Platform on AWS | Claude Models on Google Cloud (Anthropic managed) |
|---|---|---|
| Package | `@anthropic-ai/aws-sdk` | `@anthropic-ai/google-cloud-sdk` |
| Client | `AnthropicAws` | `AnthropicGoogleCloud` |
| Status | Beta | Beta |
| Constructor option | `workspaceId` | `workspaceId` |
| Environment variable | `ANTHROPIC_AWS_WORKSPACE_ID` | `ANTHROPIC_GOOGLE_CLOUD_WORKSPACE_ID` |

The constructor option has the same name in both clients, while the environment variable names the platform. A deployment that prefers environment configuration sets the variable matching its client:

```bash
npm install @anthropic-ai/aws-sdk
export ANTHROPIC_AWS_WORKSPACE_ID="<your workspace ID>"
```

```bash
npm install @anthropic-ai/google-cloud-sdk
export ANTHROPIC_GOOGLE_CLOUD_WORKSPACE_ID="<your workspace ID>"
```

Google Cloud needs one more check before installing, because two offerings share most of their name. `AnthropicGoogleCloud` belongs to the Anthropic managed offering. The Google managed offering has a different package and a different client: `npm install @anthropic-ai/vertex-sdk` provides `AnthropicVertex`. Confirm which of the two your project uses, then pick the package from the words in parentheses.

AWS has a similar split. `AnthropicAws` serves Claude Platform on AWS, and Amazon Bedrock is a separate platform with a package of its own.